Sign in with Claude (beta) confirms to another app who the user is, and does nothing beyond that. The app can't use Claude on the user's behalf, draw on the user's Claude plan, or bill the user through Claude. Anything the app charges is billed separately by the app. The feature shouldn't be confused with linked billing, in which an administrator pays for an app's Claude usage from a Claude Console organization.